A student has just installed Anthropic's repository anthropics/commerce-agents on a laptop and wants to check the shared code of the customer-facing assistant before exploring further. That shared code is the `shopping_agent` package in `shopping-agent/core`, which holds everything the shopping agent's three paths agree on.

Its tests are run with one command:

```bash
pytest shopping-agent/core/tests
```

The repository's quick start asks for Python 3.11+ and installs the seven packages and their pinned dependencies in a virtual environment:

```bash
git clone https://github.com/anthropics/commerce-agents.git && cd commerce-agents
python3 -m venv .venv && source .venv/bin/activate
pip install -r requirements.txt
```

The test path points at the core package's own tests directory. The turn loops are kept elsewhere, in `runtime-messages-api/` and `runtime-agent-sdk/`.